**Q: In Claude's compliance feed, how can I tell the difference between someone kicking off an audit log export and someone actually downloading the file?**

The Compliance API endpoint `GET /v1/compliance/activities` uses a separate type for each step. `audit_log_export_started` records that an audit log export was initiated. `audit_log_export_accessed` records that the export file was accessed or downloaded via its signed URL. The first answers "was an export begun?" and the second answers "was the file fetched?"

Claude Code network activity exports are tracked under a different name: `ccr_agent_proxy_network_events_listed` records that such an export was accessed for a given hour. Include that type in `activity_types[]` if you want to see access to both kinds of export.